**What if no legal research tool is connected when I run `/privacy-legal:dsar-response`?**

This skill, from Anthropic's claude-for-legal repository, has Claude check before producing either letter or the internal exemption analysis whether a research connector is reachable: Westlaw, an EUR-Lex or regulator-site connector, or a firm-configured research MCP. If none is configured or none returns results, that goes in the **Sources:** line of the internal reviewer note, for example:

`not connected — cites from training knowledge; claimed exemptions, response deadlines, and extension mechanisms are especially fabrication-prone, verify before asserting any exemption to a data subject or regulator`

The note stays off the letters to the data subject, and no standalone banner is added. Per-citation `[model knowledge — verify]` tags remain inline.